**Q: How does `ant` name something nested, like the events of a session? Slashes, dots, spaces?**

Colons. `ant`, the command-line tool for the Claude API, builds every command as a resource followed by an action, and a nested resource is joined to its parent with a colon:

```text
ant <resource>[:<subresource>] <action> [flags]
```

A simple resource needs no subresource part, while session events chain several segments together:

```bash
ant models list
ant messages create --model claude-opus-5-6 --max-tokens 1024 ...
ant beta:sessions:events list --session-id session_01...
```

In the last line, `beta:` is the prefix for resources that are in beta. You don't have to guess at names. `ant --help` prints the full list of resources, and adding `--help` to the end of any subcommand, as in `ant messages create --help`, shows the flags that it accepts.